Thirty days is how long Anthropic keeps on-machine session data for a Claude Enterprise organization that has HIPAA readiness enabled. Elsewhere the period is the organization's finite custom conversation retention period if one is set, or else 6 years. All three figures describe local sessions in the Compliance API. They should not be assumed for the Anthropic-held remote (cloud) sessions, which have no default period, nor for OpenTelemetry logging from Cowork and Claude Code, where storage and policy are your own.